Handover notes for a public library's book-recommendation kiosk list several identifiers with no labels, and the developer inheriting the project needs the one that tells Claude Platform on AWS which workspace a request belongs to. The format gives it away. On Claude Platform on AWS, the Claude API platform reached through an AWS account, a workspace ID is `wrkspc_` followed by an alphanumeric identifier. It goes in a header on inference and resource requests:

```
anthropic-workspace-id: wrkspc_...
```

To verify the value, he can look under **Workspaces** on the **Claude Platform on AWS** service page in the AWS Console, or in the Claude Console. On a fresh account, the workspace comes right after organization setup: once that is complete, the AWS Console prompts for one to be created.